Priya, a platform engineer, has pointed her company's runners at its own AWS account and wants proof that model calls now land there. The runners belong to a Claude Code self-hosted environment (public beta on Team and Enterprise plans), where cloud sessions execute on the organization's own infrastructure. She started a session and asked Claude to run this check:

```bash
env | grep -E 'CLAUDE_CODE_USE_(BEDROCK|VERTEX)'
```

It printed `CLAUDE_CODE_USE_BEDROCK=1`, and she nearly closed the ticket. That output only tells her the variable reached the session. The command reports configuration and says nothing about traffic. To confirm that the requests themselves go to her cloud account, she looks for them in that account's own metrics or request logs. The same holds for runners configured for Google Cloud's Agent Platform (formerly Vertex AI), where the matching variable is `CLAUDE_CODE_USE_VERTEX`.